# How to sort failures in one `catch` block with the Anthropic TypeScript SDK

**Goal:** separate what the Claude API rejected, what never got a response, and what the SDK itself refused to do.

**Step 1. Test for `Anthropic.APIError`.** The SDK throws a subclass of this class when it cannot connect and when the API answers with a 4xx or 5xx status.

**Step 2. Look at `status`.** `err.status` and `err.headers` come from the response. With no response, both are `undefined`, so read headers with optional chaining.

**Step 3. Keep a final branch.** `AnthropicError` is the parent of `APIError`, not a child of it. A plain `AnthropicError` signals a failure inside the SDK, for example its refusal to send a long non-streaming request, and it fails the test in step 1.

```typescript
try {
  await client.messages.create({
    max_tokens: 1024,
    messages: [{ role: "user", content: "Hello, Claude" }],
    model: "claude-opus-5-6"
  });
} catch (err) {
  if (err instanceof Anthropic.APIError) {
    if (err.status === undefined) {
      console.error("no response", err);
    } else {
      console.error(err.status, err.headers?.get("retry-after"));
    }
  } else {
    throw err; // a plain AnthropicError ends up here
  }
}
```

**Step 4. Account for your own cancellations.** Aborting through an `AbortSignal` in the `signal` request option, or calling `abort()` on a `client.messages.stream()` stream, raises `APIUserAbortError`. Neither the network nor the API caused it, yet it passes the `APIError` test. Code that pages someone for every `APIError` would therefore fire on deliberate cancellations.

**Step 5. Order checks from narrow to broad.** `APIConnectionTimeoutError` is a subclass of `APIConnectionError`, so a timeout-specific branch has to come before a general connection branch.